# Architecture decision record: memory for the game studio's bug triage agent

**Status:** accepted.

**Context.** One Claude Managed Agents configuration triages bug reports for every game we ship. The reports are typed by players, and the agent also fetches forum pages. It needs knowledge that outlasts a session, which memory stores (beta) supply as persistent collections of text documents.

**Decision.** Every session attaches three stores, well within the limit of 8 per session:

| Store | `access` | Reason for separating it |
|---|---|---|
| Severity guidelines | `read_only` | Shared reference used by many sessions |
| Known issues for one game | `read_only` | One store per project, archived on that game's own schedule |
| The session's working notes | `read_write` | The only memory the agent has to change |

All games keep the same agent configuration, and only the attached stores vary.

**Explicit access.** A store attached without an `access` value is `read_write`. Player text and fetched pages are untrusted input, and a successful prompt injection could get malicious content written into a writable store, where later sessions would read it as trusted memory. The two reference stores therefore always state `read_only`. The notes store remains exposed to this risk.

**Per-session guidance.** The optional `instructions` field tells the agent how to use a store in this particular session and holds at most 4,096 characters. Our Go and C# services spell the two fields `Access` and `Instructions`.

**Hosting consequence.** The layout would carry over to a self-hosted environment, where stores attach the same way and `memory_store` is the sole resource type accepted. It would not carry over to self-hosted sessions on Claude Platform on AWS or on Claude Models on Google Cloud (Anthropic managed), which can't use memory stores.